**Q: I'm drafting a three-year lab budget. Once we're approved for the Claude Team plan for scientists, the discount is permanent, isn't it?**

No. Promotional pricing on the Claude Team plan for scientists is for verified research groups and applies for 12 months from sign-up. That covers the $0 per month Standard seat and the $15 per month Premium seat. After those 12 months, seats renew at the plan's then-current price, and Anthropic says it will notify admins before that happens. Two more points affect a budget: the listed prices leave out applicable tax, and they may change at Anthropic's discretion. The promotional figures therefore describe only the first year of your three.